`redirect_uri` in the Linked billing code exchange (Claude Platform OAuth, beta) must be the same one that your pushed authorization request, the call that began the approval, carried. It travels in a JSON POST to `https://auth.claude.com/v1/oauth/token`, shown here as the Python request body:

```python
{
    "grant_type": "authorization_code",
    "code": params["code"],
    "code_verifier": code_verifier,
    "redirect_uri": "https://app.example.com/claude/billing/callback",
    "client_id": "clid_01ABcDeFgHiJkLmNoPqRsTuV",
    "client_assertion_type": "urn:ietf:params:oauth:client-assertion-type:jwt-bearer",
    "client_assertion": assertion_file.read_text().strip(),
}
```

`params` holds the callback's parameters, `code_verifier` is the stored PKCE secret, and `assertion_file` contains your client assertion. Send it at once, since the code expires after 5 minutes.